After a university merges two departments, its audiovisual coordinator has to regroup the meeting rooms, relabel them and tidy their hardware setups through an internal tool. He wonders whether each job takes a separate permission.

One Zoom classic OAuth scope, a permission that an app requests, covers all three: `room:write:admin`. The classic scopes reference in the Zoom plugin's oauth skill (`anthropics/knowledge-work-plugins`) associates it with these tasks:

- **Locations:** adding and deleting a location, updating location settings, the Zoom Room location profile and the Zoom Rooms location structure, changing a Zoom Room's location, and changing the assigned parent location.
- **Device profiles:** creating, getting, updating and deleting a profile.
- **Tags:** Create a new Zoom Rooms Tag, Edit Tag, Delete Tag, Assign Tags to a Zoom Room, Assign Tags to Zoom Rooms By Location ID, and Un-assign Tags from a Zoom Room.